A cloud credential for each developer, settings pushed out to each laptop, and separate tooling to see who spent what: these are three pieces of a Claude Code deployment on a cloud provider that Anthropic says one component replaces. That component is a self-hosted control plane for Amazon Bedrock, Google Cloud, or Microsoft Foundry, known as the Claude apps gateway.